`gen_ai.request.model` and `gen_ai.response.model` are attributes of `anthropic.messages.create`, the OpenTelemetry span that the Anthropic SDK and the Claude API emit for a Messages API request. The first holds the `model` that the request named, and the second holds the model that served the request. Their values differ when the request uses a model alias or when a fallback model served it. Two more identifying attributes sit on the same span: `gen_ai.operation.name`, whose value is `chat`, and `gen_ai.response.id`, which holds the response's `id`.